**I assumed the Claude Cookbook insurance classifier was built on thousands of real customer tickets. How big is the dataset, and where did it come from?**

It is small and synthetic. In "Classification with Claude" (Claude Cookbook, published May 19, 2024), the problem definition, data and labels were synthetically generated by Claude 3 Opus. There are two TSV files:

- `./data/train.tsv` holds 68 labeled examples, the source for retrieval-augmented generation (RAG), where relevant examples are retrieved and added to the prompt.
- `./data/test.tsv` holds 68 examples for evaluating the classification approaches.

The guide reads them in Python with pandas:

```python
import pandas as pd

test_df = pd.read_csv("./data/test.tsv", sep="\t")
train_df = pd.read_csv("./data/train.tsv", sep="\t")
```

Claude 3 Opus only produced the data. The model that the guide sets for classifying is `claude-haiku-5-5`.